Code review turns up a question at a company that tests its accounting software with a C# harness and a smaller Rust one: both still route Claude's desktop-control requests through the beta part of the SDK. Is that needed after the upgrade?

It isn't. The earlier computer use tool versions, `computer_20251124` and `computer_20250124`, are in beta, so SDK code for them passes a beta header and uses the beta namespace. A request with the `computer_toolset_20260801` toolset is sent without that header, and the code calls the Messages API through the standard client.

The setting to remove is spelled differently by language. The C# harness drops `Betas`, the same name that Go uses. The Rust harness drops its `.add_beta()` call. Java code removes `.addBeta()`, and most other SDKs call the setting `betas`. The team makes this edit in the same release as the remaining migration steps.